**What are my options for the object that `client.files.download()` hands back in Claude's Python SDK: disk only, or memory too?**

Both. Save it with `write_to_file(...)`, get bytes with `read()`, or get text with `text()`. Pick the one that fits:

```python
file_content = client.files.download("file_011CNha8iCJcU1wXNR6q4V8w")

file_content.write_to_file("output.txt")   # to disk
# or: raw = file_content.read()            # bytes, in memory
# or: body = file_content.text()           # text, in memory
```

Mind the parentheses: `read()` and `text()` are methods, not properties, so they have to be called. The download itself has a limit as well. The Files API lets you download only files created by the code execution tool or skills, and user-uploaded files are excluded.